The Claude for Nonprofits plugin was described by Anthropic on October 26, 2026 as the first of several releases that it would continue to build with nonprofit organizations. Anthropic also said that, as a public benefit corporation, it has a responsibility to make sure its products are accessible and useful to organizations working on the world's hardest problems.